Only one field can be counted on in an entry that describes a file's Microsoft Purview sensitivity label: the GUID, returned as `label_id`. Fields such as `entra_tenant_id`, `set_at`, and `has_protection` may be missing or `null`, so a parser has to tolerate both cases. A result that includes them all looks like this:

```json
{"type": "found", "labels": [{"label_id": "1e5447a7-0548-4856-b1af-4c253c3ad016", "entra_tenant_id": "f44a5b26-9898-45b5-9cf1-e62a1a758d3c", "set_at": "2026-09-30T14:02:11Z", "has_protection": false}]}
```

This object, with its `type` and its `labels` array, is the value of `purview_sensitivity_labels` in the Compliance API, a beta field for Claude Enterprise organizations.